**On Windows I added the pinned proxy for Claude Desktop on 3P under the current user's registry hive, figuring user and machine policy get merged. It has no effect. Why?**

They don't get merged: the app ignores `HKCU` policy when machine policy is present. To pin a proxy on Windows, create a `REG_SZ` value named `egressProxyUrl` under `HKLM\SOFTWARE\Policies\Claude`, holding an address such as `http://proxy.example.com:8080`. Use `HKCU\SOFTWARE\Policies\Claude` only if the rest of your registry policy lives there.

If your device already has machine policy for Claude, move the value to the `HKLM` path. Then quit and reopen Claude Desktop, which reads the key once at launch. The key requires Claude Desktop 1.44121.1 or later.